**Q: Is there a worked example of running several Claude calls at the same time instead of one after another? I learn best from something concrete.**

Yes. The Claude Cookbook notebook "Basic workflows", published December 19, 2024, has a Python example. It demonstrates the parallelization workflow, which distributes independent subtasks across multiple LLMs for concurrent processing, through a stakeholder impact analysis. Four groups (customers, employees, investors and suppliers) each get their own analysis of how market changes will affect them, and those analyses are processed concurrently. The notebook also covers two other workflows, prompt chaining and routing. Its implementations are samples meant to demonstrate core concepts and are not production code, so use the stakeholder example to learn the pattern rather than shipping it unchanged.